A developer who already has Claude Code plan its work before making changes hears that CodeRabbit built its own planning system on Claude, and he asks whether one makes the other redundant. David Loker, CodeRabbit's VP of AI, answered this in Anthropic's May 27, 2026 article: "This planning system is not meant to replace Claude Code's Plan Mode." He described it as "a higher level orchestration that happens before Claude Code." Its job is to point Claude Code in a narrow and right direction, where everything that needs to be explicit is made explicit and the team is aware of all the assumptions being made. The two work in sequence: CodeRabbit's system produces a plan, and Claude Code uses that plan to generate a fine-grained implementation plan.